List chats, called with the project owner's ID in `user_ids[]` and without `project_ids[]`, finds the owner's chats, one of three export sources before a project in the new projects experience (one ongoing conversation that Claude coordinates) is deleted through the Compliance API. The other two are the project's sessions and its attachments. Claude Enterprise organizations should note that the session list can omit some older sessions, and the delete can remove those too.

```
GET /v1/compliance/apps/chats?user_ids[]={user_id}
```